**Once the AI has generated what I asked for, the task is done, right?**

No. Claude Academy's AI Fluency for K-12 Educators course lists among the key takeaways of its "Tying it all together" lesson that the work isn't "done" when the AI finishes, and that you, the educator, belong in the loop. After the output arrives, you still evaluate it. The lesson's exercise has you note what the AI got right and what was wrong, thin, or missing. You then decide what to keep, change, or throw out, add what only you can provide, and ask whether you would put your name on the result.